The thinking type `"between_tools"` on the Claude API is accepted by Claude Sonnet 5.5 alone, where it turns thinking off at `high` effort or lower. Any other model rejects it with a 400 `invalid_request_error` such as:

```text
"thinking.type.between_tools" is not supported for this model.
```

To resolve the error, set `thinking` to a type that the target model accepts. Claude Opus 5 and Claude Haiku 5.5, for instance, take `"disabled"` at `high` effort or lower.